**Looks like I got billed twice for one thing Claude Duet bought. Who handles that?**

Link Support does, at https://support.link.com/topics/link-agent-wallet. For purchases that Claude Duet pays for with Link, Stripe's digital wallet, contact Link Support about duplicate or incorrect payment amounts, Link account problems, approval problems, payment-method issues, a Link payment you don't recognize, or a payment authorization that remains pending after a failed purchase. Questions about the order itself, such as delivery, returns, or product refunds, go to the store. Link payments are offered only in Claude Duet, a research preview for Pro and Max plans in the US, and they require a US payment method.